A travel-itinerary service calls Claude through the Anthropic TypeScript SDK and uses `.asResponse()` to get the raw `fetch()` `Response`. Out of habit, the developer adds a status check after the call to handle failures. During testing, a rejected request skips that check entirely and surfaces as an exception.

This is how the SDK handles raw responses. Both `.asResponse()` and `.withResponse()`, the two methods that expose the raw `Response`, throw an `APIError` when the response has an error status. Failure handling therefore belongs in a `catch` block, where the error's `status` and `headers` properties hold the response's status and headers.

```typescript
try {
  const response = await client.messages
    .create({
      max_tokens: 1024,
      messages: [{ role: "user", content: "Plan two days in Lisbon." }],
      model: "claude-opus-5-6"
    })
    .asResponse();
  console.log(response.statusText);
} catch (err) {
  if (err instanceof Anthropic.APIError) {
    console.log(err.status, err.headers?.get("retry-after"));
  } else {
    throw err;
  }
}
```

The same `catch` block works for `.withResponse()`.